Intercom's Fin, a customer service AI agent powered by Claude, reduced response times from 30 minutes to seconds, according to Anthropic's Intercom case study. The same case study says Fin delivers responses in over 45 languages for global customers. Each business that deploys Fin can also have a customized tone of voice and a customized answer length for the agent's replies.